The iMessage plugin for Claude Code is installed from inside a session started with `claude`, and it requires no environment variables:

```
/plugin install imessage@claude-plugins-official
```

Installing alone does not connect the plugin's server. The user has to exit that session and start a new one with the channel flag:

```sh
claude --channels plugin:imessage@claude-plugins-official
```

In the new session, the command `/imessage:configure` should tab-complete.